**"Autonomous by Design"**

"Autonomous by Design" is the title that Kostiantyn Vlasenko gave for a hypothetical book about his startup journey. Vlasenko is the creator of Respiro, an iOS app for stress management that he built with Claude Code. He offered the title in the Claude Code Day Zero Questionnaire, the founder questions in Anthropic's "Day zero: founder stories" series, in the profile dated May 1, 2026.